**WinForms and WPF integration with the Zoom Video SDK**

WinForms and WPF apps connect to the Zoom Video SDK for Windows through a C++/CLI wrapper, according to the Zoom plugin's `video-sdk/windows` skill. For WinForms, the skill lists the wrapper, the Raw Data Pipe (through which the app receives YUV frames), YUV-to-Bitmap conversion, and `InvokeRequired` for thread marshaling. WPF uses the same wrapper and adds Bitmap-to-BitmapSource conversion, the Dispatcher and `Freeze()`. The skill's guide for both is `examples/dotnet-winforms/README.md`.